A locked pricing basis gives a cost figure from a Claude eval its meaning. It is stated up front and covers three decisions: which price sheet applies, whether accounting is cache-adjusted or flat, and whether prices are promotional or standard. Locking matters because the reported cost of a single, unchanged run can vary severalfold from one basis to another.